**Filling in our dependency inventory for Claude's .NET client**

*The spreadsheet wants a package feed URL and a repository URL for Anthropic's C# SDK. Searching NuGet also turns up `tryAGI.Anthropic`. What do I enter?*

Use these two:

- NuGet: the `Anthropic` package, https://www.nuget.org/packages/Anthropic
- GitHub: `anthropics/anthropic-sdk-csharp`, https://github.com/anthropics/anthropic-sdk-csharp

You install it with:

```bash
dotnet add package Anthropic
```

`tryAGI.Anthropic` is a different library, the community-built SDK from tryAGI. Check which version your project references, because the name `Anthropic` has changed hands: versions 10 and later are the official Anthropic C# SDK, while versions 3.X and below were the tryAGI SDK before it moved to its current name. A project that still needs the former client should update its package reference to `tryAGI.Anthropic`.